Every short test that Luis sends to his company's model proxy succeeds. Yet the web developers who use Claude Code through it keep getting `403` as soon as they work on real code.

This pattern points to a web application firewall (WAF) in front of the LLM gateway, the product that forwards Claude Code's requests to the provider. Claude Code prompts carry source code and XML-style tags, and that content matches the cross-site-scripting rules that a WAF applies to request bodies. The WAF therefore returns `403` on real sessions while short test requests pass.

A gateway for Claude Code must have its path exempt from request-body WAF inspection. Luis adds that exemption, then checks it with a real Claude Code session, because a short request would have passed either way.